**Quick work and slow work in a hill-climbing round**

A round of `/claude-api hillclimb`, the workflow that improves a Claude-powered app by repeatedly changing it and re-scoring it on a fixed eval, mixes tasks of very different lengths. Editing the codebase is quick. Running the eval can take anywhere from minutes to hours. The round is arranged around that difference.

The quick tasks belong to the agent's main session and come first: it applies the change and records it in `vN/change.*`, where `vN` is the directory for that round. Next it starts the runner, meaning the eval command. Once the runner has exited, the agent checks the output files on disk, rebuilds `report.html` with the report builder (full or lite), gives the user the score and the path, and only then selects the next change.

The slow task is moved out of the user's way. In an interactive session the runner goes out as a single `Bash` call with `run_in_background: true`. The user does not have to sit through the run and can keep asking questions, and a completion notification tells the agent when the process has exited.

Handing the run to an `Agent` subagent might look like another way to free the conversation, but the loop does not do that. The eval command is launched directly. The loop has exactly one subagent, the analyzer, and the agent may spawn it while the eval is still going if that is useful.

Headless use changes the rule in one case. A one-shot `-p` run stops background work when it ends, so there the eval stays in the foreground. An SDK session that remains open follows the interactive pattern and backgrounds the runner.